To get answers with no thinking from Claude Opus 5, silence is not enough. Omitting the parameter meant no thinking on Opus 4.7 and Opus 4.8, whereas on Claude Opus 5 omission runs adaptive thinking. The request must opt out explicitly and keep effort at `high` or lower, since the Claude API returns a 400 if the opt-out is paired with `xhigh` or `max`. In the Ruby SDK the opt-out is:

```ruby
thinking: { type: "disabled" }
```